**Restricting the models that unified Claude uses**

Two controls shape model choice in the unified Claude experience, the Claude Enterprise product that combines Chat and Cowork. The first is the organization's model allowlist, which applies there. The second holds unified Claude to Sonnet and Haiku models and opens new sessions on Claude Sonnet 5.5 at low effort, while leaving other products untouched. That second control is Efficient mode, enabled either for chosen custom roles or organization-wide from the Models page.